Dmitri set `chatAdvancedFileAnalysisEnabled` to `false` across his company's Claude Desktop on third-party (3P) deployment. Staff report that Claude still runs code against spreadsheets attached in Chat.

The cause is Unified Claude, which is on by default in current versions of Claude Desktop. On a device that can run Claude's virtual machine, Unified Claude turns on advanced file analysis, the feature that runs sandboxed code against attachments, even where `chatAdvancedFileAnalysisEnabled` is `false`.

To disable it, Dmitri adds `"Bash"` to `disabledBuiltinTools`. This works because advanced file analysis uses the same shell tool as a task's sandbox. The entry has a wider effect that he should weigh first: Claude also can't run commands with its shell tool in tasks or Code sessions, including tasks that users start from the home screen.